**When a regulation can be read two ways**

Some regulatory text supports two readings. In that situation, Claude is directed to state openly that the ambiguity exists and to flag the passage for counsel, rather than present one reading as definitive. The rule comes from policy-diff, the skill run as `/regulatory-legal:policy-diff` in the regulatory-legal plugin of Anthropic's claude-for-legal repository. That skill diffs a regulatory change against a policy library, and it names definitive interpretation of ambiguous regulatory text as one of the things it does not do.